Dana manages bookings for a small theatre and is having an assistant built that presses the "Confirm" button on the ticketing site. Her developer asks whether the button has to be located by its position on screen or whether it can be pointed at as a page element.

Either works with `left_click`, a tool in the browser toolset of the Claude Messages API. Its input type, `BrowserLeftClickInput`, describes a left-click at a viewport coordinate or on an element by reference. A coordinate is a point in the browser viewport counted in pixels from the left and top edges. A reference is a string such as "ref_7" returned by an earlier `read_page` or `find` result; it is scoped to the tab that produced it and goes stale after navigation or a major re-render. By contrast, the drag tool `left_click_drag` takes coordinates only.